**Telling sign-in prompts apart in Claude Desktop's Code tab**

Wording and session type show which sign-in problem you have in the Claude Desktop app. Text beginning `Authentication required` belongs to Claude Code's Not logged in error and not to the `Sign in again to continue` card. If the card itself turns up while you're in a Remote Control session, a more recent sign-in may be what's being requested, and the feature that can ask for one is Trusted Devices.